**Connectors in Claude for Financial Advisors**

The Claude for Financial Advisors plugin from Anthropic ships with new connectors to three categories of software: portfolio platforms, CRMs (customer relationship management systems) and planning tools. According to Anthropic's announcement, these connectors include BlackRock, Addepar, Envestnet, iCapital, Orion, Wealthbox, Wealth.com, and Zocks. They come bundled in the same plugin as a set of skills for financial advisors.